**`hashlib.sha256(prompt.encode()).hexdigest()` as a cache key**

`hashlib.sha256(prompt.encode()).hexdigest()` computes the lookup key for the journal, the JSON file of saved subagent results in Anthropic's Python orchestration mode example for the Claude API. Its only input is the prompt text. Neither the model name nor the effort level contributes to the hash, so a given prompt maps to the same entry whatever `MODEL` and `EFFORT` are set to. Any edit to the wording yields a different key and therefore a cache miss.

```python
key = hashlib.sha256(prompt.encode()).hexdigest()
cached = _load_journal().get(key)
```